**Removing a member from the Claude organization: effect on Claude Tag**

Removing a member from a Claude organization deletes no Claude Tag data. The member loses access within minutes, and Claude stops responding to them in Slack. Routines they set up in one-to-one direct messages are turned off. Their account link (between their Slack and Claude accounts), their direct-message conversations, and the notes from those conversations stay until the workspace is disconnected.